An email from a customer in France reaches Olu, who manages a support team. The customer asks for a copy of her personal data and wants an incorrect detail fixed. Olu needs to tell the legal team how much time they have.

According to the `compliance-check` skill in Anthropic's Legal Productivity Plugin (GitHub repository anthropics/knowledge-work-plugins), these are data subject requests under the GDPR, the General Data Protection Regulation, which covers the personal data of individuals in the EU/EEA. The skill lists six request types: access, rectification, erasure, portability, restriction and objection. The customer's email involves access and rectification.

The skill gives a deadline of 30 days to respond, extendable by 60 days for complex requests. It cautions that regulatory requirements change frequently and that it does not provide legal advice, so Olu's legal team should verify the current deadline with authoritative sources.